**My MCP server's UI resources vanished from the @-mention suggestions in Claude Code. Did support for them get removed?**

They were left out of the lists, but they can still be read. Claude Code 2.1.281 (September 23, 2026) changed MCP resource lists to skip MCP Apps UI resources. Two places are affected: the resource list tool, and the suggestions that appear when you @-mention a resource. Reading an MCP Apps UI resource by its URI still works, so if you know the URI, the resource remains reachable that way. The change named only MCP Apps UI resources, so their absence from those two lists on 2.1.281 or later is expected behavior.